**Q: Every few months a new hire rediscovers that our connector breaks Claude's earlier thinking and reopens the same debate. How should we close it?**

Record the cause as "measured and decided" in your migration report. That label is for preserved-thinking breaks on the Claude API that have no append-only form, meaning no natural way to get the same result without changing what was already sent. A connector that re-lists its tools without the `inline-tools-2026-09-15` beta is one such case on models like Claude Opus 5.5. The entry states what was measured, which `prefix_mismatch_behavior` value was chosen (`"error"` or `"drop_block"`), and what keeping the shape costs. With those written down, the next person has no reason to argue it again.